A newly hired operations coordinator has to route a request to the right people but doesn't yet know the organization. Which project does it belong to? Who is in the infrastructure group? Her employer organizes its work in YouTrack.

The YouTrack plugin for Claude has six lookup tools that answer questions like these. Two concern projects: `find_projects` and `get_project`. Two concern individual users: `find_user` and `get_current_user`. The last two concern groups: `find_user_groups` and `get_user_group_members`.

She could ask Claude to look for the relevant project with `find_projects`, locate the infrastructure group with `find_user_groups`, and list the people in it with `get_user_group_members`. A specific colleague can be looked up with `find_user`. Using the plugin requires automatic OAuth client registration in YouTrack.